**Getting a finished fix in front of customers**

A typo in the price list has been on the bakery's ordering site since morning. Keiko, the freelancer who maintains it, has just corrected it in Claude Code, and the owner is asking when customers will see the right numbers. The site runs on Vercel, and Keiko wants the shortest path from corrected code to the live version.

With the Vercel plugin for Claude Code installed, that path is a single slash command:

```
/deploy
```

The `/deploy` command pushes an application to production, the version that real visitors use. One-command production deployments are among the plugin's key features, and the deployment happens without Keiko leaving her coding environment. The plugin also handles Vercel CLI authentication and project linking automatically. If she prefers plain words to a command, saying "deploy my app to Vercel" triggers the deployment too.